**Worked example: finding stuck deals and scheduling a digest with Claude Tag**

A sales lead wants to know which deals have stalled at the third stage of the pipeline, and she would also like a weekly overview. Her team uses Claude Tag, mentioned as @Claude, with the CRM connected.

**Choosing the channel.** Both requests cover the pipeline, so she sends them in the team's sales channel. That channel has the same CRM connection as the account channels, which is the condition for making these requests there.

**Wording the query.** Her first draft asks about "stage 3 deals". Her CRM calls that stage "Proposal", and Claude Tag matches the stage and field names the CRM uses, so she rewrites the message:

```
@Claude which deals are at Proposal, and how long has each been there?
```

Claude Tag can query the CRM for the deals at that stage along with the time each has spent in it. The deals with the longest times are the ones she looks at first.

**Putting the overview on a schedule.** For the weekly view she asks for a routine, a task that Claude Tag runs on a schedule:

```
@Claude post a pipeline digest from the CRM in this channel every Monday.
```

**Managing it later.** The routine is not hers alone to control. Any member of the channel can list it or disable it by name, so a teammate can turn the digest off if the team stops needing it.